**Q: My team assumes fine-tuning always beats prompt work if we want a model to answer from our own documents. Is there any real argument for sticking with prompts for Claude?**

There are two, both recorded in the evaluation log of the Claude Cookbook's "Retrieval augmented generation" guide (July 2, 2024), which drew on the Claude documentation of that time.

First, prompt engineering preserves the model's general knowledge. Fine-tuning risks catastrophic forgetting, in which the model loses general knowledge that it had before.

Second, prompt engineering is more effective at helping the model understand and use external content, such as retrieved documents. That point bears directly on your case, since retrieval augmented generation (RAG) has Claude draw on your internal knowledge bases or support documents to answer domain-specific questions.